**Pinning a git marketplace without typing a commit SHA**

An administrator who wants a git plugin marketplace fixed at its newest commit can let the in-app configuration window do it, in Claude Desktop on 3P version 20.24353.0 or later. The window sets the entry's `ref` to the newest commit when the marketplace's **Sync automatically** switch is turned off, and it removes that pin when the switch is turned on again. Watch the effect on a marketplace that needs a pin before its plugins install automatically: automatic installs start with **Sync automatically** off, and they stop once it is on again.